A nonprofit's AI use policy should require a person to check AI output before it leaves the organization, and the Claude account's settings should agree with that requirement. Artifacts can reach outsiders by email invitation or by link, so an Owner on a Team or Enterprise plan should configure both to fit the review rule. The controls for this outside sharing are in Organization settings > Artifacts.